**I'm on a Mac and only care about which sites a command can reach. Can Anthropic's Sandbox Runtime leave the filesystem mostly alone?**

Yes. The README of Anthropic Sandbox Runtime (`srt`) has a macOS recipe for restricting only the network. Set the top-level `default` to `"allow"`, set `network.default` to `"deny"`, and list the permitted hosts in `allowedDomains`:

```json
{
  "default": "allow",
  "network": {
    "default": "deny",
    "allowedDomains": ["github.com"],
    "deniedDomains": []
  },
  "filesystem": { "denyRead": [], "allowWrite": [], "denyWrite": ["~/.aws"] }
}
```

Here the command may reach `github.com`, and `filesystem.denyWrite` still protects `~/.aws` from writes. The top-level `"allow"` value works only on macOS. The README warns that this mode stops a command from reaching other hosts but not from writing a file that later runs outside the sandbox, such as a shell startup file.